**Q: Effort value for the Haiku step in a model sweep? Same "low" as the others?**

No. In the Python ladder code of the Claude Cookbook cost optimization guide (published August 9, 2026), only the Opus and Sonnet rungs pass an explicit effort string, `"high"`, `"medium"` or `"low"`. The Haiku rung passes `None`, since Haiku 4.5 doesn't take an effort parameter at all. Each tuple below holds a label, a model constant defined in the notebook, and the effort value:

```python
[
    ("opus · effort=high", OPUS, "high"),
    ("opus · effort=medium", OPUS, "medium"),
    ("opus · effort=low", OPUS, "low"),
    ("sonnet · effort=high", SONNET, "high"),
    ("sonnet · effort=medium", SONNET, "medium"),
    ("sonnet · effort=low", SONNET, "low"),
    ("haiku", HAIKU, None),
]
```

That gives Haiku a single rung on the ladder, while Opus and Sonnet get three each.